**I've been issued an Enterprise Admin API key with `read:claude_tag`. Is that enough to start adding host rules to Claude Tag?**

No, that scope only lets you read. On top of the general Claude Tag API prerequisites, managing a Bundle's domain entries (its allow and block rules for hosts) takes three things:

1. **The right scopes.** The Enterprise Admin API key in `ANTHROPIC_API_KEY` needs `write:claude_tag` to make changes, while `read:claude_tag` covers reading.
2. **The Bundle's ID**, which starts with `capp_`. Find the Bundle to get it.
3. **An attachment.** Attach the Bundle to every channel or workspace where the entries should apply.

The API is in beta, and only Claude Enterprise organizations can use it.